**`document_index` and `document_title`**

`document_index` and `document_title` are the two fields in a Claude citation that identify the cited document. `document_index` tells which document was cited when the developer provided more than one. `document_title` gives back the title the developer assigned through the document block's `title` field. Both come from Claude's citations feature, which can be enabled on documents sent to Claude on Google Cloud's Vertex AI.